**Q: I assumed app-protection policies on Claude would only work on company-issued hardware. Half our staff use their own iPhones. Are they out of luck?**

No, personal devices are covered. Claude for Intune, the managed version of Claude for iOS for Enterprise plan organizations that use Microsoft Intune, supports Intune app-protection policies. IT teams can apply those policies to the app on employee-owned iPhones and iPads as well as on company-owned ones.

The app also supports Microsoft Entra Conditional Access. If you use Conditional Access, Claude for Intune has to be registered in your Microsoft Entra tenant, which happens when an Entra admin grants admin consent for it.